# Worked example: planning connectors for a quarterly review

Priya leads operations at a company on the Claude Team plan that runs on Google Workspace. Before a quarterly review she lists three things she wants from Claude in claude.ai and matches each one to a connector, meaning an integration between Claude and an outside service.

**Scheduling the review.** The Google Calendar connector can check her conflicts for next week and add the event. Because the company is on Team, an Owner or Primary Owner must enable Google Calendar for the organization before Priya can see it in her connector list. She also notes that Google Calendar can email guests when Claude adds, changes or deletes an event, so she plans to tell Claude not to notify them while the date is tentative.

**Updating the materials.** The agenda is in Google Docs, the figures are in Sheets, and the presentation is in Slides. Live editing of all three formats is what Claude's Google Workspace connectors offer.

**Getting the admin involved.** Priya does not administer the company's Google Workspace; Tomás does. She sends him the Claude support article "Use Google Workspace connectors" (https://support.claude.com/en/articles/10166901-use-google-workspace-connectors), since it holds the setup steps for a Google Workspace admin and also covers editing Docs, Sheets and Slides live.

With those three settled, Priya wonders what else her team could link to Claude. She opens the Connectors directory at https://claude.ai/customize/connectors and scrolls through it. The listings include verified integrations as well as community integrations, and she notes the ones that match tools her team already uses.